Chloe's terminal fills with raw message objects whenever her Python agent runs. She only wants the agent's words and a short line saying how the run ended and what it cost.

The Python Claude Agent SDK's message types let her filter. An `AssistantMessage` carries content blocks, and each `TextBlock` has readable `text`. A `ResultMessage` has a `subtype`, such as `success`, and `total_cost_usd`, which can be `None` and must be checked before formatting:

```python
from claude_agent_sdk import AssistantMessage, ResultMessage, TextBlock


def print_response(message):
    if isinstance(message, AssistantMessage):
        for block in message.content:
            if isinstance(block, TextBlock):
                print(block.text)
    elif isinstance(message, ResultMessage):
        cost = (
            f"${message.total_cost_usd:.4f}"
            if message.total_cost_usd is not None
            else "N/A"
        )
        print(f"[done: {message.subtype}, cost: {cost}]")
```

She calls `print_response(message)` on each message from a `ClaudeSDKClient`'s `receive_response()`. Each query then shows the agent's text followed by a status line like `[done: success, cost: $0.0042]`.